**Configuration review: Microsoft Entra ID settings for a Claude connector**

The change under review prepares an MCP server at `https://mcp.example.com/mcp` for use as a connector in Claude. The domain is verified in the tenant, the API app registration issues v1.0 access tokens, the OAuth client has its own registration, and Azure App Service Authentication validates the token audience. The API app's manifest currently contains:

```json
"identifierUris": [
  "api://{client-id}"
]
```

**Comment 1: the URL is missing.** Claude sets the OAuth `resource` parameter to the complete MCP server URL, including `/mcp`. Entra issues a token when that value is listed as an Application ID URI on the registration that represents the protected API, and the default `api://{client-id}` entry alone doesn't cover it. Add the URL under **Expose an API** so the manifest reads:

```json
"identifierUris": [
  "api://{client-id}",
  "https://mcp.example.com/mcp"
]
```

**Comment 2: the audiences are in the wrong list.** The change puts the API app's Application (client) ID under **Allowed client applications**. That list is separate from the one that governs audience checks. The server needs the API app's Application (client) ID and its `api://` URI in **Allowed token audiences** in order to accept tokens issued for the API.

**Comment 3: v1.0 tokens need a third audience.** Because this registration issues v1.0 tokens, the `aud` claim can be the MCP server URL itself. Add `https://mcp.example.com/mcp` to **Allowed token audiences** as well.

**Comment 4: confirm the client's permission.** The client and the API are separate app registrations here, so the client must hold an API permission for the scope the API exposes, and that permission has to be admin-consented. Please verify this on the client registration before the next sign-in test from Claude.